**Two services edit the same Managed Agents agent. How do I stop one from overwriting the other?**

*Our deploy pipeline and an admin tool both update the agent's configuration, and I'd like a stale write to fail loudly instead of silently winning.*

Send the `version` field with each update. In Claude Managed Agents, supplying `version` when you update an agent gives you optimistic concurrency, meaning that the update is checked against the version you supplied, and a mismatch returns a 409 error. Treat that 409 as the signal that your `version` no longer matches.

Make sure that both services really send it. On July 22, 2026, `version` became optional on agent updates, and a request that omits it applies the update unconditionally. A service that drops the field gets no mismatch check.